Before signing off on a release, a QA tester for a real estate company's React Native app is listing which inputs the "join virtual tour" form must never leave empty. The tour runs on Zoom, and she wants to know what the join call insists on. According to the join-meeting example in the Zoom plugin, a partner-built Claude plugin in the anthropics/knowledge-work-plugins GitHub repository, the wrapper validation in `@zoom/meetingsdk-react-native` requires two fields when `joinMeeting` is called: `meetingNumber` and `userName`.

```tsx
import { useZoom } from '@zoom/meetingsdk-react-native';

const zoom = useZoom();

await zoom.joinMeeting({
  userName: 'participant-name',
  meetingNumber: '123456789',
  password: 'meeting-password',
  userType: 1,
});
```

Her test plan therefore marks the visitor's name and the tour's meeting number as mandatory, because those are the two values that the package's validation demands. The values in the code are placeholders.